# Worked Example: One Oversized Wheel in a `claude-agent-sdk` Release

This hypothetical case follows a release of the Claude Agent SDK for Python in which one wheel is too large for PyPI.

**The build.** Five runners each produce a wheel. `ubuntu-latest` yields `manylinux_2_17_x86_64`, `ubuntu-24.04-arm` yields `manylinux_2_17_aarch64`, `macos-latest` yields `macosx_11_0_arm64`, `macos-15-intel` yields `macosx_11_0_x86_64`, and `windows-latest` yields `win_amd64`. The platform tags are applied by `scripts/build_wheel.py`, which downloads the Claude Code CLI binary, builds the wheel and retags it. The same `scripts/` directory holds `download_cli.py` (gets the CLI binary for the current platform), `update_version.py` (sets the SDK version in `pyproject.toml` and `_version.py`) and `update_cli_version.py` (sets the CLI version in `_cli_version.py`).

**The problem.** Suppose the `win_amd64` wheel is larger than 250 MiB. That is this project's per-file limit on PyPI, raised from the 100 MiB default in pypi/support#12263, and PyPI rejects anything above it.

**What the publish job does.** It leaves the `win_amd64` wheel out and puts a warning on the run. The other four wheels and the sdist, or source distribution, are published. The oversized wheel can still be found among the run's build artifacts.

**What a user on that platform gets.** Running this command there installs the sdist:

```bash
pip install claude-agent-sdk
```

Since the sdist includes no bundled CLI, the SDK uses a separately installed Claude Code.

**Changing the assumptions.** Had all five wheels been over the limit, or had the sdist been over it, the release would have failed.